**Q: My office network sends outbound traffic through a proxy. How do I get the MCP Inspector CLI to reach a remote server through it, while skipping the proxy for certain hosts?**

Set the conventional proxy environment variables. For connections to remote HTTP/SSE servers, the MCP Inspector CLI uses `HTTPS_PROXY` or `HTTP_PROXY` to select the proxy, and it accepts their lowercase forms too. Hosts listed in `NO_PROXY` are exempt.

```bash
export HTTPS_PROXY="$PROXY_URL"
export NO_PROXY="$EXEMPT_HOSTS"
mcp-inspector --cli https://api.example.com/mcp --transport http --method tools/list
```

Here `$PROXY_URL` and `$EXEMPT_HOSTS` stand for your own values. No Inspector-specific flag is involved, and the Inspector web client's backend follows the same variables.